**Q: We label our claude.ai Projects with cost codes, and I grouped the analytics usage report by that tag. Where does the value land in the response? My parser also missed a key that I'm sure I sent.**

Look in `group.tags`. In the Claude API's beta endpoint `GET /v1/organizations/analytics/usage`, that field holds the row's value for each tag in `group_by[]`, nested under the tag's namespace:

```json
{"claude_project": {"cost_code": "CC4410"}}
```

The missed key is probably a matter of letter case. Tag keys match ignoring case, so the key in a row can differ in case from the key you sent; compare keys case-insensitively. Handle two kinds of null as well. The whole `tags` field is null unless a tag is in `group_by[]`, and an individual value is null for usage that has no value for that key.